The session is the Claude Managed Agents resource that runs an agent, and it is stateful. In practice, its transcript remains in storage until you delete it. Managed Agents is in beta, and this behavior is stated together with the product's zero data retention (ZDR) status: not eligible, except for self-hosted Managed Agents under Legacy ZDR.